A reliability technician drags a spreadsheet of maintenance work orders into the chat each week and wonders whether a scheduled skill could use it automatically. In Claude for Manufacturing it cannot. The `### Export files` inventory in the plant profile has one row per file, with the columns File pattern, What it is, System, Cadence and Covers. Files are identified in onboarding Step 3 and must be confirmed by the user, never accepted from inference alone. A file dragged into the conversation, rather than landing in the export folder, is recorded with cadence manual:

```markdown
| cmms_maintenance.csv | Maintenance work orders | CMMS (file) | manual | last 90 days |
```

A manual file works for a run that the technician starts herself, but no scheduled skill can rely on it.